**I've got a client ID and secret for my Zoom bot. What request turns those into a usable token?**

POST to `https://zoom.us/oauth/token` with `grant_type=client_credentials` as the body and an `Authorization: Basic` header holding `CLIENT_ID:CLIENT_SECRET` in base64. No user interaction is involved. The returned `access_token` then goes in a Bearer header on the Zoom Chatbot API endpoint. The Zoom Plugin's API Selection Guide (Anthropic's knowledge-work-plugins repository) shows it this way:

```javascript
const credentials = Buffer.from(`${CLIENT_ID}:${CLIENT_SECRET}`).toString('base64');
const response = await fetch('https://zoom.us/oauth/token', {
  method: 'POST',
  headers: { 'Authorization': `Basic ${credentials}` },
  body: 'grant_type=client_credentials'
});

const { access_token } = await response.json();

fetch('https://api.zoom.us/v2/im/chat/messages', {
  headers: { 'Authorization': `Bearer ${access_token}` }
});
```